**Data for a "spent versus allowed" display**

A dashboard comparing what a Claude Managed Agents (beta) session has spent with what it may spend finds both numbers on the session object. The limit is in `budget`. The consumed list cost, meaning consumption priced at public list rates, is `usage.list_cost`. For the time component, the dashboard needs the running time behind the runtime charge, in which overlapping work by concurrent threads is not double counted. That value is the session's `usage.active_seconds`.